Structured outputs on Claude Platform behave differently under customer-managed encryption keys (CMEK) depending on the model. With Claude Fable or Claude Mythos models, the feature is turned off in CMEK organizations, and that includes this setting on tools:

```
strict: true
```

With other models, the data that structured outputs store at rest is encrypted with the customer's key.